A wholesale florist runs a Java back end and a C# desktop utility, and both need to show how a company plugin is offered to staff. The developer copied field names with underscores from a Python example, and neither project compiles.

The SDKs spell these Plugins API fields by language. The API, which serves Claude Enterprise organizations, calls a setting's value `installation_preference`, and it reports whether a plugin follows its marketplace's default in `organization_installation_preference_inherited`.

For the Java back end, the names are `installationPreference` and `organizationInstallationPreferenceInherited`; the PHP SDK uses the same spellings. For the C# utility, they start with a capital letter: `InstallationPreference` and `OrganizationInstallationPreferenceInherited`, which is also how the Go SDK writes them. The underscore form `installation_preference` is what appears in the JSON response and in Python code.